**`coworkEgressAllowedHosts`: no more automatic hosts (Claude Desktop)**

`coworkEgressAllowedHosts` lost its automatic additions in Claude Desktop v2.37337.1 (2026-10-13). The hosts of the organization's inference provider, gateway and OTLP (OpenTelemetry Protocol) collector, along with `api.anthropic.com`, were no longer added to it by the app. Administrators had to list those hosts themselves if tools call them.